# How to fetch an RBAC Group's members with curl

This procedure calls List RBAC Group Members, a beta organization endpoint of the Claude API that returns the people in one RBAC Group. It belongs to the RBAC Groups API, which is offered to Claude Enterprise organizations only.

**1. Put the group ID in a variable.** The endpoint identifies the group through its single path parameter, the string `rbac_group_id`. Set `RBAC_GROUP_ID` to the ID of the group you want to inspect.

**2. Put the key in a variable.** Store it as `ANTHROPIC_API_KEY`. The request passes it in the `Authorization` header after the word `Bearer`.

**3. Send the request.**

```bash
curl https://api.anthropic.com/v1/organizations/rbac_groups/$RBAC_GROUP_ID/members \
    -H 'anthropic-version: 2026-10-21' \
    -H "Authorization: Bearer $ANTHROPIC_API_KEY"
```

The `anthropic-version` header takes a string and is optional for this endpoint. The command above sends it with the value `2026-10-21`.

**4. Read the members.** A successful call returns status 200 with the members in an array named `data`. In a sample response, a member looks like this:

```json
{
  "created_at": "2024-10-30T23:58:27.427722Z",
  "email": "user@example.com",
  "rbac_group_id": "rbac_group_012rppKaSVsmTo6NqRDXQXNF",
  "type": "rbac_group_member",
  "user_id": "user_01WxYzAbCdEfGhJkMnPqRsTu"
}
```

Five fields appear there: the timestamp `created_at`, the address in `email`, the group's `rbac_group_id`, the object's `type` and the member's `user_id`. For a quick roster, collect `email` and `user_id` from every element of `data`.